`/memory` was changed in Claude Code 2.1.285 so that Auto-memory can no longer be turned on from certain sessions. The restriction covers background sessions and sessions that one of Claude Code's own tools started. Turning Auto-memory off from those sessions still works.